Claude's Spend Limits API lets a Claude Enterprise organization lift one member's spend cap for the length of an incident. The cap goes up when the incident starts and returns to its earlier state after the incident closes. Make the raise depend on your incident management system, for example by demanding a live incident ID to which the member is assigned. Writing the higher limit requires an Enterprise Admin API key with the `write:spend_limits` scope. Claude Platform (Claude Console) organizations cannot use this API.